**Questions and answers: Joe Tustin of Cyera on people, time and Claude**

Joe Tustin is Principal Technologist for Applied AI at Cyera, an AI security company where R&D primarily uses Claude Code and the rest of the staff use Claude Cowork. The answers below summarize his remarks in an interview on claude.com about the human side of the rollout.

*Did everyone at Cyera take to Claude right away?*
No. Tustin said the response ran across the whole spectrum. Once Claude was enabled, user numbers spiked sharply because some employees were already Claude users or used some sort of AI. He called the other group very interesting: to them it was a new tool, and they didn't trust it.

*What do employees notice after they start using it?*
They find that certain work had been part of their role all along. In his words, "it's not that it was never part of their job, but that they never had time to do that part of their job."

*Does Tustin think people like working this way?*
He thinks enjoyment rises a lot once someone gets to the stage of making things for the fun of it.

*What does he want leaders to understand?*
Learning these tools requires time, and the hours have to come from somewhere. He named two sources, the "work bucket" and the "personal bucket."

*What follows from that for the company?*
Tustin tied it to a commitment: "We want people to be really proficient at using AI, so we have to invest in enablement." Enablement here means the training and support that a company provides so that employees can learn the tools.